Async tools on the Claude Messages API exclude several kinds of call. A call to a server tool can't be async, and neither can a call to a tool of the MCP connector. The wait tool, which Claude calls to wait for a result, is excluded too. So is any call that Claude's code made through programmatic tool calling. Being async means that a call's first result has `status: "running"`, and that is possible only for custom tools that the request defines.